A queue worker at a meal kit company adds Claude to a new recipe-testing Slack channel just as something else changes that channel. The worker receives `409`, saves the channel ID from the response, and schedules a follow-up edit against it. That follow-up is risky.

With the Claude Tag API, a beta for Claude Enterprise organizations only, `409` plus `slack_channel_set_up_settings_conflict` means that another change overlapped the channel setup request. The request stored no setting, apart from the reply mode exception. The overlapping change might have removed or replaced the channel, so the value in `error.details.slack_channel_id` can't be relied on. The worker should drop the scheduled edit and, if the team still needs Claude in the channel, send the setup request again.